Claude in Microsoft Foundry attaches conditions to two of Anthropic's data handling arrangements. Legacy zero data retention (Legacy ZDR), under which prompts and responses are not stored at rest after the response except to comply with law or combat misuse, goes to eligible customers who request it, subject to Anthropic's approval. HIPAA readiness, the arrangement for protected health information (PHI), treats Claude in Microsoft Foundry as an eligible service when you meet the HIPAA readiness requirements for Microsoft Foundry.